**Why a "just verify it once more" step raises the whole bill**

A support bot on Claude Managed Agents (beta) replies to one customer question at a time. Adding a step that has a model confirm, vote on or regenerate each reply is paid for on every reply, so the cost is multiplied across all of them. Where the step lives makes no difference: a second session, a separate model call and a loop in the application all count as extra passes. A demand for high accuracy does not change the recommendation to skip them, although a checker the user explicitly requests is built and its cost disclosed.